**Q: My understanding is that GC AI is built on Claude and aimed at company legal departments. Do I have that right, and what work does Claude do in it?**

That's correct. GC AI is a legal platform built on Claude and tailored for in-house legal teams. In its listing in the Powered by Claude directory on claude.com, the company says it uses Claude to power three kinds of workflow: contract analysis, redlining (marking up proposed changes to a document) and legal research. GC AI says it supports these workflows with domain-specific prompting, system-level context and enterprise-grade guardrails, and it claims faster and more accurate legal outcomes as a result. The directory tags GC AI as Business intelligence.